**Onboarding memo: what to learn before touching our Claude agent code**

New engineers on the agent team should begin with Anthropic's "Build a tool-using agent" tutorial for the Claude API. It constructs a calendar-management agent in five stages called rings. Every ring is a complete program that runs on its own and introduces exactly one new concept, so you can paste any of them into an empty file and run it. The first ring makes a single hardcoded tool call, and the fifth hands the whole job to the SDK tool runner.

Between those endpoints the agent gains three abilities: it works with more than one tool, it copes with parallel tool calls (several calls in one response), and it survives tool errors. Those three are what turn a one-off call into a production-shaped agent.

While typing the loop yourself, learn the five elements of the protocol by name:

1. `stop_reason`, the response field that your loop checks.
2. `tool_use` blocks, in which Claude asks for a tool to be run.
3. `tool_result` blocks, in which your code answers.
4. `tool_use_id`, which ties each answer to its request.
5. `is_error`, the flag that marks an answer as a failure.

Move to the tool runner only after that. It is a beta SDK abstraction that performs the repeated cycle for you: call the API, check `stop_reason`, run the tools, append the results, go again. Your remaining work is to write each tool as a function, hand the runner the list of functions, and collect the final message when the loop is finished.